The `append_messages()` pattern injects a follow-up user message into the Claude Python SDK's tool runner (beta). Iterate over the runner, skip any message whose stop reason isn't `tool_use`, and fetch the tool result. When a result exists, append three items: Claude's message, the tool result and your follow-up. The first two are needed because the call disables the runner's automatic append for that iteration.

```python
for message in runner:
    if message.stop_reason != "tool_use":
        continue

    tool_response = runner.generate_tool_call_response()
    if tool_response is not None:
        runner.append_messages(
            message,
            tool_response,
            {"role": "user", "content": "Please be concise."},
        )
```

Turns without a tool call leave the state alone, so the loop can exit.